One chat message sent in Claude is enough to get a person counted for the day. So is a Cowork session that contains message activity or tool use. Claude Code qualifies when a local or remote session is associated with your Claude Enterprise organization and involves git activity or tool use. Meeting any of these tests makes someone an active user for that day in the Claude Enterprise Analytics API.